`--format yaml` began printing a list as one YAML list in version 2.17.0 of Anthropic's `ant` CLI, released on 2026-12-07. That version also started listing environment variables in the `--help` output and in the man page, and it added a `user_profile_ids` filter for listing workspaces. The help text with the environment variables is shown by:

```sh
ant --help
```